Think of the server API key as the self-hosted counterpart of a Claude API key. With the hosted service, meaning Claude Managed Agents as Anthropic runs it, a Claude API key authenticates your code's requests. In self-hosted Claude Managed Agents the requests go to your own server, and the server API key authenticates them. Both services have the same API, so the SDK and the `ant` CLI work with your server. Setup generates the server API key.